**400 error after adding a type filter to Bedrock List Events**

*I filter Managed Agents session events on Amazon Bedrock by type. The call worked until I added the MCP elicitation types, and now it returns 400. What's going on?*

The beta List Events endpoint (`GET /anthropic/v1/sessions/{session_id}/events`) filters through the `types[]` query parameter. Its values are the same strings you see in the `type` field of returned events, such as `user.message` or `agent.tool_use`, and omitting the parameter returns every event type.

Two values are conditional. When the service doesn't support MCP elicitation, a request naming `agent.mcp_elicitation` or `user.mcp_elicitation_response` is rejected with a 400 error. The fix is to drop those two types from `types[]` and send the request again.